"Levers skipped" is a required part of the report that `/claude-api cost-optimize` writes for a Claude API project. It names every cost-cutting lever that was deliberately passed over and gives the reason for each, including levers dropped for platform availability. The record exists for the next person on the project, so that decisions already made are not reopened. It sits after the proposed changes and before the next step.